Telling a private chat message apart from one sent to everyone or to the waiting room takes one value in a Zoom Meeting SDK app. In the Zoom plugin's Windows example, private messages carry `SDKChatMessageType_To_Individual`, messages to everyone carry `SDKChatMessageType_To_All`, and waiting room messages carry `SDKChatMessageType_To_WaitingRoomUsers`. The value is read from the incoming message `chatMsg`, and its type is `SDKChatMessageType`:

```cpp
SDKChatMessageType msgType = chatMsg->GetChatMessageType();
```